**Q: What exactly is `ant`? A colleague told me to "just use ant" to check something on our Claude account, and I have never heard of it.**

`ant` is the Anthropic CLI, a command-line program for the Claude API. It exposes every Claude API resource as a shell subcommand, so the objects you would otherwise reach through HTTP requests or SDK code, such as agents, environments, skills, vaults, files and sessions, are reachable from a terminal. You name the resource and then the action. This command, for example, lists models:

```sh
ant models list
```

Your colleague means that you can run a command against the API from your shell without first writing a program for it.